Async tools on the Claude API let an application respond to a slow tool call right away and deliver the result later. The Claude Models API reports each model's support under `async_tools` in `capabilities`. If `async_tools.supported` is `false`, a 400 error comes back for any request that includes the `wait_20261101` tool or a `tool_result` block with this status:

```
status: "running"
```

A `true` value leaves other rejections possible, such as for a call that can't be async or an organization with HIPAA readiness enabled.